A homework-help site uses Claude Models on Google Cloud (Anthropic managed). Its developer wants a tool that fetches the cases Anthropic sends for review, and starts from a URL that contains the workspace. She also needs to know which role to ask for.

The fit is the Safety Cases API, in beta and part of the Compliance API, which must be turned on. On this platform, the caller needs the IAM permissions for Safety Cases, which `roles/claude.admin` includes. Those permissions cover every workspace, so limit who gets them.

Her URL has to change. Requests use the base URL without the workspace, with the API's path appended, such as `/v1/compliance/review/cases`. They authenticate with Google Cloud credentials. Code written for `https://api.anthropic.com` needs both the credentials and the base URL replaced. Listing Safety Cases and getting a 200, even with an empty list, confirms list access.